Three teams handle Claude refusals on the Messages API, and each wants the cheaper retry on a second model. The first needs nothing custom, so it picks server-side fallback or client-side fallback and gets the credit automatically. The second uses Resumable Messages, so it retries with the resumption token and receives an equal credit; its refusals return `null` in `fallback_credit_token`. The third writes its own retry code, which makes it the one that reads and redeems a token by hand through fallback credit, the beta named `fallback-credit-2026-07-01`.